To give Claude a multi-step task from inside the Chrome browser, a user on any paid Claude plan can open the side panel, and a session begins right away. On an Enterprise plan this works only after an owner has turned on both Claude in Chrome and Cowork in the cloud, and enabling just one of them is not enough. The session that opens in the Claude in Chrome side panel is a Claude Cowork session.